**Q: Would the Claude Fable 5 and Mythos 5 card be the place to read about Claude Mythos Preview as well?**

Go to the Claude Mythos Preview System Card for that model. It documents Claude Mythos Preview alone and is at https://www.anthropic.com/claude-mythos-preview-system-card.

This makes the Preview model the exception among the Mythos models. Claude Mythos 5, Claude Mythos 5.1 and Claude Mythos 5.2 each share a system card with the Claude Fable model of the same version, which is why those titles name two models. The card you mentioned is Anthropic's detailed documentation of Claude Fable 5 and Claude Mythos 5, while the Preview card has no Fable partner.